Looking up a product and then its supplier takes two tool calls in sequence, and Claude can make that sequence even when it thinks only once, before the first call. Multi-step tool use does not depend on reasoning between the steps. Such reasoning, available on supported models like Claude Sonnet 5.6 as interleaved thinking on Claude Platform, changes where thinking appears in the turn.